**Q: I'm writing Go against the Claude API and need to read and change the Google data controls on one of our user profiles. Where does that live in the SDK?**

In the Anthropic Go SDK (anthropic-sdk-go), these are beta methods nested under `client.Beta.UserProfiles.Providers.Google.DataControls`. `Get` reads the controls with GET /v1/user_profiles/{user_profile_id}/providers/google/data_controls, and `Update` changes them with a POST to that same path. Each takes a context, the user profile ID as a string, and its own params type.

```go
var query anthropic.BetaUserProfileProviderGoogleDataControlGetParams
current, err := client.Beta.UserProfiles.Providers.Google.DataControls.Get(ctx, userProfileID, query)

var params anthropic.BetaUserProfileProviderGoogleDataControlUpdateParams
updated, err := client.Beta.UserProfiles.Providers.Google.DataControls.Update(ctx, userProfileID, params)
```

Both calls return `*anthropic.BetaGoogleManagedDataControls` and an error, so `current` and `updated` have the same type.